Mei hesitates to have typos flagged in her Claude Code prompts. They are full of variable names, paths, and flags, with some sentences in Japanese, and she expects nearly every word to be marked.

Claude Code's spell checking, enabled through the `spellcheck` setting, passes over text that looks like code:

* Commands such as `/help`, `@` mentions, URLs, file paths, and flags such as `--verbose`
* Words containing digits, underscores, or a capital letter after the first
* Anything in backticks

Names like user_id or getUser are therefore left alone, and she can wrap a plain lowercase identifier in backticks to exempt it.

Her Japanese sentences stay unmarked as well. Claude Code skips Chinese, Japanese, Korean, Thai, Lao, Khmer, and Myanmar text. The feature is off by default and needs aspell, hunspell, or ispell on her `PATH`.